**`BetaMessageParam` content is optional in three Claude API SDKs**

`BetaMessageParam` is the union of beta user, assistant, and system message types in the SDKs for API version `2026-10-21`. Because content is optional on the system member, each language marks it as possibly absent:

| SDK | How absence appears |
| --- | --- |
| TypeScript, `@anthropic-ai/sdk` v1 | `content` can be `undefined` |
| C#, v13 | `BetaMessageParam.Content` can be `null` |
| Java, v3 (beta) | `content()` returns `Optional<BetaMessageContentParam>` |

Outside beta, Java v3's `content()` returns a plain `MessageContentParam` with no `Optional` around it.